**Three ingredients of a Go tool**

A name like `"get_weather"`, a description string, and a function that does the work are enough to define a tool for the beta tool runner in the Claude Go SDK, the helper that automates the tool-calling loop. The parameter schema needs no argument of its own: it is produced by reflection over the struct type that the function takes as input. These three values go to `toolrunner.NewBetaToolFromJSONSchema`, whose result pairs the finished tool with an error.

```go
getWeather, err := toolrunner.NewBetaToolFromJSONSchema(
	"get_weather",
	"Get the current weather in a given location.",
	func(ctx context.Context, input GetWeatherInput) (anthropic.BetaToolResultBlockParamContentUnion, error) {
		return anthropic.BetaToolResultBlockParamContentUnion{
			OfText: &anthropic.BetaTextBlockParam{Text: "20°C, Sunny"},
		}, nil
	},
)
if err != nil {
	log.Fatal(err)
}
```